`Organization` is the Common Room object type for accounts already in a user's workspace, and it is the likely choice when a request concerns the user's existing accounts. The Prospector usage guide of the Common Room plugin, a partner-built plugin in anthropics/knowledge-work-plugins, gives two example requests that point to it: "Which of my accounts are showing buying signals?" and "Show accounts that haven't engaged in 90 days".